Every few seconds, a cron script at a regional brewery checks a shared folder for new batch-analysis requests and hands each one to a helper process on the cellar's server. Its author wants Claude to do the analysis and wonders whether the folder trick has to stay.

Claude Managed Agents (beta) replaces it with self-hosted sandboxes. An environment of type `self_hosted` acts as a work queue. Whenever the developer creates a session that targets that environment, Anthropic enqueues the session as a work item. The piece that remains on the cellar's server is the environment worker, a process on the brewery's own infrastructure that serves the queue by claiming those items. With the `ant` CLI on Linux, and with the environment's ID and key exported, an always-on worker starts like this:

```bash
ant beta:worker poll --workdir /workspace
```

New work then arrives as sessions against the environment.